`web_search` finds pages and `web_fetch` reads a URL, and a Claude Managed Agents config sets either one to `enabled: true` only when the job names something that needs it. An open-ended or general-purpose job does not qualify, so both stay off in that case. Sites known in advance go into the enabled tool's `allowed_domains`. Under `limited` networking they also go into the environment's `allowed_hosts`, a step that opens those sites to the sandbox too.